**Printing Claude's reply after a Go tool run**

After the beta tool runner in the Anthropic Go SDK finishes, Claude's words sit inside a slice of `BetaContentBlockUnion` values. Each one has to be narrowed before its text can be printed. A mistake to avoid is writing the case for `TextBlock`: this message uses Beta-namespace types, so the correct match is `anthropic.BetaTextBlock`, obtained through a type switch on `AsAny()`. In the code, `runner` was created with `client.Beta.Messages.NewToolRunner`.

```go
message, err := runner.RunToCompletion(context.Background())
if err != nil {
    log.Fatal(err)
}
for _, block := range message.Content {
    switch block := block.AsAny().(type) {
    case anthropic.BetaTextBlock:
        fmt.Println(block.Text)
    }
}
```